**Claude Code message: `Couldn't send feedback`**

Any message that begins with `Couldn't send feedback` means the feedback service did not confirm a report submitted from Claude Code's feedback dialog, the one opened by `/feedback`, `/bug`, or `/share`. Assume the report was not received. The text after those opening words, when there is any, gives the reason, as in this example:

```text
Couldn't send feedback (couldn't reach the service). If it keeps failing, you can file at https://github.com/anthropics/claude-code/issues instead.
```